From his own shell, a food-truck app's developer can print the private key without trouble, but the container that needs it can't open it. He generated the certificates by hand for MCP tunnels on Claude Platform (research preview), to let Claude reach a menu MCP server through the Docker Compose stack.

Two different users are involved. `data/tls.key` belongs to the host account that ran `openssl`, while `mcp-proxy` runs as the non-root UID 65532 and sees the file through the `./data:/data:ro` bind mount. A host-owned file can't be opened by that container unless its world-read bit is set. The reference install fixes this right after signing the server certificate:

```bash
chmod 644 data/tls.key
```

The compose setup is one reference approach, and adapting it to an organization's security requirements is the deployer's responsibility.